**Why the reasoning comes last in a math plan**

A teacher who is prepping reads the arc first and the reasoning second. On that basis, the `k12-lesson-plan-creation` skill in Anthropic's k12-teacher-skills repository puts a math lesson's rationale after the teaching path, past the exit ticket. There the plan identifies two or three parts the lesson depends on, named as noun phrases and briefly justified, including the central visual or model with a single sentence explaining it. That closing section is titled "If you adapt this lesson".